**Where are a federation rule's conditions and service account in the response?**

Q: After archiving a federation rule with the Claude API, I looked for `service_account_id` at the top level of the JSON and found nothing. Where does it live?

A: It's nested. The Archive Federation Rule example response puts the conditions in `match` and the resolved account in `target`:

```json
{
  "match": {
    "audience": "audience",
    "claims": {
      "foo": "string"
    },
    "condition": "condition",
    "subject_prefix": "subject_prefix"
  },
  "target": {
    "service_account_id": "svac_01SDCCSbTxrXDpWc1phhtcfK",
    "type": "service_account",
    "service_account_name": "service_account_name"
  }
}
```

So `match` holds `audience`, `claims`, `condition` and `subject_prefix`. Under `target` you get `type`, shown as `service_account`, along with `service_account_id` and `service_account_name`. The path you want is `target.service_account_id`.